# How to enable HIPAA readiness on the Claude API and audit your feature use

HIPAA readiness is the Claude API arrangement under which data can be retained with safeguards for protected health information (PHI). These steps apply to organizations that are eligible for it.

1. **Separate the workloads first.** Enforcement happens at the organization level, not per workload. Anything that does not require HIPAA readiness belongs in a different organization, since it might otherwise run into `400` errors.

2. **Execute the BAA.** In the Claude Console, an organization admin goes to the Data privacy page at `platform.claude.com/data-controls/privacy` to review and execute Anthropic's standard BAA. If you cannot open the page or find the option, ask an organization admin to do it. When the standard agreement will not do and a negotiated BAA is required, the route is the Anthropic sales team.

3. **List every feature that your requests touch.** Check each against HIPAA eligibility instead of testing for errors. An ineligible feature may return a `400`, but a request that succeeds is no proof of coverage, and PHI must not pass through it.

4. **Review user profiles.** The `/v1/user_profiles` API stores metadata about your end customers, with no prompts or outputs. A HIPAA-enabled organization can use it, yet it is not a HIPAA-eligible service, so the profile data you send must be free of PHI. Profiles are not eligible for zero data retention (ZDR) either, and they are kept under standard policy until you delete the profile.

5. **Review telemetry.** OpenTelemetry export for `/v1/messages` is not HIPAA eligible, although HIPAA organizations can export metadata. Spans produced by the SDK travel straight from your environment to your exporter. After delivery, the service you chose holds the data, outside Anthropic, under its own retention and access controls.